**Q: I'm new to worktrees. Claude Code is asking whether to keep or remove mine as I exit. "Remove" just deletes the folder and my commits stay on the branch, right?**

No, removal takes the branch too. Claude Code shows this prompt when you exit an interactive session in a worktree Claude created with git and the worktree has work in it, such as changed or untracked files or new commits.

Choosing remove deletes the worktree directory and its branch, along with all the work in them, including commits made on that branch. Choosing keep preserves both the directory and the branch so you can come back later. To return, run this from the main checkout with the session ID printed on exit:

```bash
claude --worktree <name> --resume <session-id>
```